**Q: I did set `--max-turns` on my `claude -p` run, and it sailed right past the limit with my mod loaded. Is the flag broken?**

Check your Claude Code version first by running this in your shell:

```bash
claude --version
```

Two versions matter for mods. From v2.1.299, prompts that a mod submits are refused once the run reaches its limit. From v2.1.304, the turns of subagents that a mod spawns also count toward `--max-turns`. On a version between those two, your mod's prompts are stopped at the limit, but its subagents' turns aren't counted. Update Claude Code if yours is earlier than v2.1.304.